Reverse-tunnel services such as ngrok are not a way to publish an Inference hooks endpoint. Anthropic's network policy blocks these hosts, and they are not supported for an AI security server, the HTTPS service that returns allow or deny verdicts on governed requests. Run the server on a domain you control. Inference hooks themselves are available only to Claude Enterprise organizations.